**Script-supplied credentials for Claude Desktop 3P on Macs and Windows PCs**

Suppose model requests from Claude Desktop 3P need a credential or header that a script on the device produces, and the organization runs both macOS and Windows. The script lives at a different path on each system, so the Enterprise Admin Console takes two entries. Select the **Helper script** credential kind, enter the Windows location in **Helper script (Windows)**, and enter the macOS location in the plain **Helper script** field.